Ravi administers tools for a hospital's scheduling office. One add-on needs a different install arrangement in several places, and he tracks those choices on sticky notes that no script can read.

The Anthropic Python SDK manages a plugin's installation settings per target through `client.organization.plugins.installation_settings`, where `target` is the path value identifying what a setting applies to.

```python
# client: an Anthropic Python SDK client
settings = client.organization.plugins.installation_settings
settings.update(target, plugin_id=plugin_id, **params)
settings.list(plugin_id)
settings.remove(target, plugin_id=plugin_id)
```

`update` POSTs to /v1/organizations/plugins/{plugin_id}/installation_settings/{target} and returns a `PluginInstallationSetting`. `remove` sends DELETE to that path and returns a `DeletedPluginInstallationSetting`. `list` calls GET /v1/organizations/plugins/{plugin_id}/installation_settings and returns `SyncPageCursor[PluginInstallationSetting]`. For `update` and `remove`, `target` is positional and `plugin_id` is keyword-only, while `list` takes `plugin_id` first. This resource has no `create` method.